**Image size limits for `screenshot` and `zoom` results**

Image size limits apply in full to the Claude API's browser use tool (`browser_toolset_20260801`), because the API doesn't downscale toolset images. An `image` block over your model's limits causes `invalid_request_error`. A stricter per-image limit takes effect once the request holds more than 20 images, and that count includes screenshots and `zoom` images in earlier results. Your application is responsible for resizing each screenshot before returning it in a `tool_result`.